**Q: My understanding is that the initiating-coverage skill always makes three revenue breakdowns for every company. Correct?**

Not quite, because the third is conditional. In Anthropic's financial-services repository, the equity-research plugin's initiating-coverage skill handles financial modeling in Task 2, and Step 2 (Model Revenue) describes three views of revenue. Claude is instructed to build a breakdown by product or category, running 20-30 rows, and a breakdown by geography, running 15-20 rows. The third view, revenue by channel, is labeled "if applicable," so it is built only when it fits the company being covered. The product and geography tables carry no such condition. Channel here means the route to the customer, such as direct sales, e-commerce or retail stores.